**"Your practice profile learns" (ip-legal cold-start interview)**

"Your practice profile learns" is the closing note of the cold-start-interview skill in the ip-legal plugin of Anthropic's claude-for-legal repository. The skill interviews a user about their intellectual property practice and writes a practice profile, a plain text file describing how that practice works. Once the profile is written, the skill tells Claude to end with this note. The note says the profile gets better as the user works with the plugins. It adds that when a skill's output feels off, "that's usually a position to tune," and that the output will say which position it is.